**Design note: hostnames in MCP Tunnels**

In MCP Tunnels (private beta), Claude reaches each private server at a hostname of the form `<route>.<tunnel-domain>`. That name has to agree in the MCP Gateway configuration, the server certificate and, in one OAuth setup, the metadata that the MCP server publishes.

**Gateway configuration.** The required `routes` field maps a hostname or a prefix to an upstream URL. The optional `tunnel_domain` field, which has no default, gives the base domain for resolving prefixes, and once it is set the route keys are subdomain prefixes. The other required fields are `listen_addr`, `tls.cert_file` and `tls.key_file`, while `log_level` falls back to `info` and `shutdown_timeout` to `30s`.

```yaml
tunnel_domain: abcd1234.tunnel.anthropic.com
routes:
  mcp: http://your-mcp-server:8080
  auth: http://your-auth-server:8080
```

**Server certificate.** The gateway presents this certificate in the inner TLS handshake, and it is not uploaded to Anthropic. Its SAN must include a DNS name matching `<route>.<tunnel-domain>`, and a wildcard `*.<tunnel-domain>` covers every route. An organization that issues it through its own PKI must also ensure the following: a direct signature by a CA registered on the tunnel, an AuthorityKeyIdentifier equal to that CA's SubjectKeyIdentifier, `serverAuth` in any ExtendedKeyUsage extension, current validity, an RSA key of at least 2048 bits or an ECDSA key of at least P-256, and a SHA-256 or stronger signature.

**OAuth metadata.** When the auth server sits behind a source IP allowlist, the split-endpoint setup sends backend OAuth calls through the tunnel. The MCP server's `/.well-known/oauth-protected-resource` then uses tunnel hostnames for both values:

```json
{
  "resource": "https://mcp.<tunnel-id>.tunnel.anthropic.com",
  "authorization_servers": ["https://auth.<tunnel-id>.tunnel.anthropic.com"]
}
```

The prefixes `mcp` and `auth` match the route keys above.